Which number should an upload handler compare against the cap: the size of the PNG file a user selected, or the size of the encoded data that goes into the request? For Claude, the encoded data is what counts. Encode first, measure second, and keep the result at or under 5 MB for each picture. That is how the per-image limit for Messages API vision works on both Amazon Bedrock and Amazon Bedrock (bedrock-runtime), where it is stated as 5 MB base64-encoded.